**I still export `SERVER_PORT` from my v1 setup to pick the MCP Inspector's proxy port. Is that what it does now, and which ports do MCP Apps use?**

`SERVER_PORT` was v1's proxy port, and its role has shrunk. The MCP Inspector's web backend now consults it only as a fallback for the MCP Apps sandbox port, when `MCP_SANDBOX_PORT` is unset or invalid.

Two variables control the MCP Apps ports:

| Variable | Listener | Default |
| - | - | - |
| `MCP_SANDBOX_PORT` | MCP Apps sandbox | `6275` |
| `MCP_APP_ORIGIN_PORT` | App-origin server, used by MCP Apps that declare `_meta.ui.domain` | `6278` |

With either one, a value of `0` asks the operating system for a free port. A leftover `SERVER_PORT` can therefore move your sandbox port, so set `MCP_SANDBOX_PORT` explicitly or remove the old export.